**Q: I want visitors to enter their email before they can watch a bonus video on my site. Is there something in the Email List Growth - Automations.app plugin for that?**

Yes, the `content-gate-popups` skill covers this. A content gate, or content locker, holds material back until the visitor submits a form. According to the plugin's Claude marketplace listing, the skill plans and sets up email capture content gate popups and content lockers for a resource, a video or a bonus page. Part of its work is deciding which material stays public and which material unlocks after the visitor submits an email address.